**I can barely code. Is it realistic to build a litigation tool on Claude, and how would I brief it on a case?**

At least one person reported doing it. A user quoted on Anthropic's Claude for legal teams page said they built their litigation platform on Claude with virtually no coding background because they needed it for a real trial. The breakthrough, they said, was treating Claude like a member of the case team: "onboard it with chronology, key excerpts, and themes the way you'd onboard a partner joining mid-case." They described the resulting work product as far beyond what they would have done on their own. This is one user's account, and it names no model version.